**When does the clock start on a temporary Claude upload: first use or upload?**

*Our Java batch job uploads PDFs hours before any message references them. If I give a file a lifetime, I assume it counts from the first time Claude reads it?*

It counts from the upload. In the Claude Java SDK, you give a Files API file a lifetime by calling `.expiresInSeconds(...)` on `FileUploadParams.builder()`, so hours spent waiting in your queue use up that lifetime. Choose a value that covers the wait:

```java
FileUploadParams params = FileUploadParams.builder()
    .file(Paths.get("/path/to/doc.pdf"))
    .expiresInSeconds(86400L)
    .build();
```

Pass `params` to `client.files().upload(...)`, which needs no beta header on SDK 2.56.0 or later. The value can't be changed afterward, and a message that references an expired file fails. Expiry is also not a guaranteed-deletion control.